A `permissions` block does not exist in MCPB manifests. MCPB, the format that packages a local stdio MCP server with its runtime, offers no manifest-level scoping of the filesystem, the network or processes, and the server runs with full user privileges. Boundaries therefore have to be enforced in the server's tool handlers. The `build-mcpb` skill of the `mcp-server-dev` plugin covers that work in `local-security.md`.